**Q: I figured the Claude Security config audit builds its option list from our docs and treats environment variables as options too. Does it?**

Neither assumption matches how it works. The Configuration Interaction Audit in the Claude Security plugin for Claude Code enumerates options from parser ground truth: option registries, config-file parsers and CLI flag tables. Documentation supplies claims about intent and is never the inventory. The scope is options read at runtime from a configuration file or CLI flags. An environment variable or a runtime command enters the picture when it writes the same internal variable as one of those options, and it is then recorded as a precedence source for that variable.